**Different Claude Code settings for different teams**

An organization that wants one set of developers to run Claude Code under different centrally delivered settings than another set needs three things. It must be on an Enterprise plan. It must not have HIPAA enabled, since the feature isn't offered there yet. And the groups must already be defined, whether synced through SCIM from the identity provider or created as custom groups in the admin console. With those in place, server-managed settings can use group configurations instead of one organization-wide configuration.